An application sends a request asking Claude to summarize a conversation, receives a block in return, removes the summarized messages from its history, and puts the block at the start of `messages`. The Claude API did not pick the moment; the application did, by making the request from a loop that the developer wrote. This workflow is compaction on demand, one of two beta kinds of server-side compaction.